**Q: I put `defer_loading: true` at the top of my `computer_toolset_20260801` entry and got `invalid_request_error`. How do I lazy-load it?**

On Claude Messages API client toolsets, `defer_loading` belongs on each member (each tool in the set) inside `configs`, never on the entry. A member's setting looks like this, and it has to be repeated for every enabled member:

```json
"screenshot": { "defer_loading": true }
```

All enabled members need the same value, because under tool search the toolset loads and expands as one definition. Mixed values return `invalid_request_error` too.

Once every enabled member defers, only a tool search tool that isn't itself deferred can surface the toolset. Declare one, such as `tool_search_tool_bm25_20251119`, in the same request. These rules also cover `browser_toolset_20260801`.